A head of engineering at a health-tech firm worries that everything her team knows about insurer requirements sits in one specialist's memory. Medallion's setup, described in Anthropic's September 14, 2026 article, shows one answer. Medallion uses Claude Tag, the beta product that puts Claude in Slack as a teammate. An engineer posts a payer-rules question in Slack, and Claude Tag replies by drawing on three kinds of material: past expert responses, historical data, and unstructured internal resources. The article says this breaks the knowledge silo, because the expertise builds up in the Slack channel instead of in one person's head. In-house experts still provide oversight and corrections, so Claude Tag does not answer alone.